**Support levels of four features with async tools**

Async tools in the Claude Messages API let tool calls keep running and accept results later. Four other features combine with them at different levels:

| Feature | With async tools |
| --- | --- |
| Mid-conversation tool changes | Supported |
| Message threads | Supported with limits |
| Server-side fallback | Supported with limits |
| Inference hooks | Available only to Claude Enterprise organizations |